**I'm writing error handling for EFS bucket attach requests. How should I treat `storage_profile_mismatch` and `transcripts_storage_required`?**

Both come back in `error.details.error_code` when an Admin API request fails to attach a customer-owned Amazon S3 bucket to a workspace under Enterprise Frontier Safeguards (EFS, in beta).

`storage_profile_mismatch` enforces a pairing rule: the bucket and the workspace must have the same user profile, or both must have none. Surface the error's `message`, because it says what to do.

`transcripts_storage_required` means the request needs a second storage field. Set `inference_data_privacy.transcripts_storage`, which sends Transcripts and Safety Cases to your bucket, in the same request. Give it type `external` and the same ID as `safeguards_storage`.